**Lab exercise: mark a test run as unfinished in each SDK**

*Goal.* A coding agent on the Claude Messages API, running `claude-opus-5-6`, calls `run_tests`, which takes 4 minutes. Make the call async: reply immediately with a `tool_result` block that carries the running status, and send a second `tool_result` for the same call once the tests end. The request also has to declare the wait tool in `tools`; this exercise covers only the status.

*Step 1: the string SDKs.* TypeScript and Ruby take the value as text. Put `status: "running"` on the block, which TypeScript types as `Anthropic.ToolResultBlockParam`.

*Step 2: fields with constants.* In C#, set `Status = ToolResultBlockParamStatus.Running` on a `ToolResultBlockParam`. Go runs the same words together into one identifier: `Status: anthropic.ToolResultBlockParamStatusRunning` on an `anthropic.ToolResultBlockParam`.

*Step 3: upper-case values.* Java chains `.status(ToolResultBlockParam.Status.RUNNING)` onto `ToolResultBlockParam.builder()`. PHP hands `status: Status::RUNNING` to `ToolResultBlockParam::with(...)`, and that `Status` is `Anthropic\Messages\ToolResultBlockParam\Status`.

*Step 4: Rust.* Start from the tool call:

```rust
call.result("...").status(ToolResultBlockParamStatus::Running)
```

*Check your work.* Look for `is_error` on every block that you wrote. One `tool_result` block can't hold both `is_error` and `status`. Rust's `error_result()` sets `is_error`, so it can't be the base for step 4. The same rule covers any SDK: where a helper fills in `is_error` on your behalf, leave the helper out and assemble the `tool_result` block yourself.